`inferenceBedrockSsoStartUrl` is one of the four `inferenceBedrockSso*` keys that enable in-app AWS sign-in for Claude Desktop on 3P with Amazon Bedrock. Changing its value has a visible effect for users who were already signed in. When an administrator deploys a different URL, the app has no stored IAM Identity Center token for that new URL, so it presents the **Sign in with AWS** page the next time it launches.